`type`, `id`, `created_at` and `expires_at` identify and date a Message Batch object on Claude's Message Batches API. The `type` value is `"message_batch"`, and an `id` looks like `msgbatch_01HkcTjaV5uDC8jWR4ZsDV8d`. In Anthropic's example response, `expires_at` falls exactly one day after `created_at`, which lines up with the rule that batches expire if processing does not complete within 24 hours.

```json
{
  "id": "msgbatch_01HkcTjaV5uDC8jWR4ZsDV8d",
  "type": "message_batch",
  "created_at": "2024-09-24T18:37:24.100435Z",
  "expires_at": "2024-09-25T18:37:24.100435Z"
}
```